Someone who only needs to look at agents on Claude Models on Google Cloud (Anthropic managed) can do so with the predefined IAM role `roles/claude.viewer`. Listing agents (`GET /v1/agents`) falls under `agents.list`, while reading one agent or its versions (`GET /v1/agents/{agent_id}/versions`) falls under `agents.get`. Writing takes `roles/claude.user` or `roles/claude.admin`: a new agent (`POST /v1/agents`) requires `agents.create`, a change (`POST /v1/agents/{agent_id}`) requires `agents.update`, and archiving (`POST /v1/agents/{agent_id}/archive`) requires `agents.archive`.